`get_final_message()` returns the complete message from a stream opened with the `client.messages.stream(...)` helper in the Anthropic Python SDK. On the async client it is awaited inside the `async with` block, and calling `to_json()` on the result gives the message as JSON. The other streaming form, `client.messages.create(..., stream=True)`, does not build this final message for you.

```python
import asyncio
from anthropic import AsyncAnthropic

client = AsyncAnthropic()


async def main() -> None:
    async with client.messages.stream(
        max_tokens=1024,
        messages=[{"role": "user", "content": "Explain tides briefly."}],
        model="claude-opus-5-6",
    ) as stream:
        message = await stream.get_final_message()
        print(message.to_json())


asyncio.run(main())
```